"What does a better score actually look like on the page?" asks the editor of a bedtime story app built on the Claude API. The developer has a chart but nothing to read aloud.

The final report of `/claude-api hillclimb`, the workflow for improving an app against a fixed eval, answers with two or three before/after transcript pairs. Each pair shows one prompt twice, side by side: the output under the baseline version and the output under the winning version.

The cases are picked to illustrate the behavior the changes were targeting. If the rounds went after stories that ended abruptly, the pairs show a rushed ending next to a complete one for the same request. The editor can then judge the quality change directly instead of taking the number on faith.